**Q: How do I see who we owe and who owes us, by age, using the Arfiti plugin in Claude?**

Two commands cover this. `/aged-payables` presents the Arfiti server's AP (accounts payable) aging with certification, vendors overdue by 1+ days, amounts coming due and credits. It can optionally add days payables outstanding over the real period. `/aged-receivables` does the counterpart for AR (accounts receivable): the server's aging with certification, overdue (1+ days) figures, credits, optional days sales outstanding over the real period, and example follow-up that is labelled as such. The plugin's marketplace listing says both commands use the same script, `format_aging.py`.